`meetingUUID` and `parentUUID` are two Zoom Apps SDK properties that the Zoom plugin's breakout room guide lists as key concepts. `meetingUUID` is unique per room, so its value changes when a user moves to a breakout room. `parentUUID` holds the UUID of the original meeting, and it links all breakout rooms to the main meeting. The guide's examples read them this way:

```javascript
const { meetingUUID } = await zoomSdk.getMeetingUUID();
const context = await zoomSdk.getMeetingContext();
const parentUUID = context.parentUUID || meetingUUID;
```